**Q: I've seen "Covered" and "Not covered" labels for Claude Code and Cowork features, but where is the actual contractual list of what Anthropic's BAA includes?**

Look in the Implementation Guide for HIPAA Entities, which is on the Anthropic Trust Center (trust.anthropic.com). It holds the contractual list of Eligible Services under Anthropic's Business Associate Agreement (BAA).

The labels you saw serve a day-to-day purpose. They let people in a Claude Enterprise organization with the HIPAA configuration applied check whether a given Claude Code or Cowork feature can be used to process protected health information (PHI). When you need the list in its contractual form, use the Implementation Guide. It also gives the full list of eligible and non-eligible API features, since not all API features are covered.